The absence of a `fallback` content block does not prove that the primary model answered. Under the Claude API's beta `fallbacks` parameter, those blocks mark switch points only, and sticky turns omit them. A TypeScript check that also covers sticky turns looks at usage data and confirms that the final stop was not a refusal. What it searches `response.usage.iterations` for is the entry type `fallback_message`:

```typescript
const servedByFallback =
  (response.usage.iterations ?? []).some(
    (entry) => entry.type === "fallback_message",
  ) && response.stop_reason !== "refusal";
```